**Q: My MCP server needs the user's API key for another service. I'll just add an `apiKey` string field to my elicitation form. That's fine, isn't it?**

No. Model Context Protocol (MCP) servers must not use form mode elicitation to request sensitive information such as passwords, API keys, access tokens, or payment credentials. In form mode, the client itself collects the data from the user.

Those interactions belong in URL mode, where the server provides a URL for the user to open. URL mode keeps the data out of band, so the key never passes through the client or the LLM context. Check first that the client declared URL mode in its `elicitation` capability, as in `{ "form": {}, "url": {} }`. If it didn't, return a `MissingRequiredClientCapabilityError`.